In a real estate listing generator, the settings screen offers three models, Claude Haiku 5.5, Claude Sonnet 5.5 and Claude Opus 5.5, with a "learn more" link beside each. The developer copied the Sonnet link and swapped the model name to produce the other two, and the Opus address now differs from the one Anthropic lists.

Each of the three models has a separate system card, Anthropic's detailed documentation of a model, and the addresses do not follow one pattern:

- Claude Haiku 5.5: https://www.anthropic.com/document/claude-haiku-5-5-system-card
- Claude Sonnet 5.5: https://www.anthropic.com/document/claude-sonnet-5-5-system-card
- Claude Opus 5.5: https://www.anthropic.com/claude-opus-5-5-system-card

The Haiku 5.5 and Sonnet 5.5 links contain `/document/`, while the Opus 5.5 link does not. The developer stores all three addresses exactly as written.